A hand-built HTTP request to the Claude API has no Anthropic SDK to pass tracing information along, so the Go program does that job itself. The goal is for the Claude API's spans, its timed records of the request, to connect to the program's OpenTelemetry trace. The request headers must therefore hold the trace context of whichever span is active in `ctx`. A third-party client needs the same step. One line from the OpenTelemetry `propagation` package handles both cases:

```go
propagation.TraceContext{}.Inject(ctx, propagation.HeaderCarrier(req.Header))
```